# True or False: Five Claims About the Anthropic Java SDK

**1. "Both Google Cloud backends read the same environment variables."**
False. The `fromEnv()` methods share only their use of Application Default Credentials. `VertexBackend`, for Claude Models on Google Cloud (Google managed), looks at `CLOUD_ML_REGION` and `ANTHROPIC_VERTEX_PROJECT_ID`. `GoogleCloudBackend`, for the Anthropic managed offering, looks at `ANTHROPIC_GOOGLE_CLOUD_WORKSPACE_ID` and `ANTHROPIC_GOOGLE_CLOUD_PROJECT`. Both classes also have `builder()`.

**2. "The Bedrock artifact also covers Claude Platform on AWS."**
False. That platform needs `com.anthropic:anthropic-java-aws` and its `AwsBackend` class, available in beta. `AwsBackend.fromEnv()` combines `ANTHROPIC_AWS_WORKSPACE_ID` with the AWS default region/credential chain, and `AwsBackend.builder()` is the alternative.

**3. "Exactly two platform backends are in beta."**
True. They are `GoogleCloudBackend` (Claude Models on Google Cloud, Anthropic managed) and `AwsBackend` (Claude Platform on AWS).

**4. "Jackson 2.19.4 is the minimum version."**
False. Jackson is the library that the SDK uses to serialize and deserialize JSON. Version 2.19.4 is the default dependency, while compatibility starts at 2.13.4. Older Jackson versions have bugs that can affect the SDK. It does not work around all of them and expects users to upgrade Jackson instead.

**5. "Reflection rules out ProGuard and R8."**
False. The SDK does use reflection, yet `anthropic-java-core` is published with a configuration file of keep rules, which tell those tools what to preserve. ProGuard and R8 should find and apply the rules automatically. Copying them by hand is possible if necessary.